# How to finish a Claude Code gateway rollout: four items to configure separately

A gateway, the proxy that your organization runs between Claude Code and a model provider, routes model API requests. Several other parts of the setup need their own attention.

**1. Keep network egress open.** Version checks and downloads go from Claude Code directly to Anthropic and do not follow the gateway path. Allow outbound access to Claude Code's required domains even after the gateway is in place.

**2. Account for a corporate HTTP proxy.** Claude Code sends its requests through the proxy named in `HTTPS_PROXY`, and requests bound for the gateway are included. If you host Claude apps gateway (Anthropic's self-hosted gateway) and the proxy applies to it, sign-in needs one of two things. Either the proxy's hostname resolves to private addresses, or the gateway host appears in `NO_PROXY`:

```bash
export HTTPS_PROXY="http://proxy.example.com:8080"
export NO_PROXY="gateway.example.com"
```

**3. Decide on startup analytics.** Once a session signs in to a Claude apps gateway, Claude Code turns off the client analytics that it would send to Anthropic. Analytics from startup, before that sign-in, are a separate matter. To keep them off too, deliver `DISABLE_TELEMETRY` in the client-side managed settings on every device.

**4. Settle model selection.** Developers pick the answering model with the `/model` command or with model environment variables. On Claude apps gateway, you can limit their options with an `availableModels` allowlist defined per group.